**Asking a person only before "Send to press"**

A print shop's agent works in desktop production software, and the owner wants approval only for the button that starts a print run. With the computer toolset (beta, Python and TypeScript SDKs), the approval callable `confirm` can't single out that button. It receives the tool and its input, not the screen, so it can't tell what a click at a given point does.

Choose the tools to gate by the applications reachable on the desktop. To fail closed, approve only tools with no effect on the desktop:

```python
from anthropic.tools.computer import BetaComputerConfirmContext

NO_EFFECT = {"screenshot", "zoom", "cursor_position", "wait"}


def confirm(context: BetaComputerConfirmContext) -> bool:
    if context.member in NO_EFFECT:
        return True
    return ask_user(f'Allow the "{context.member}" tool?')
```

`context.member` is the tool's name, and `ask_user()` is the shop's own function for asking a person. A refused call gets an error result, and the run continues.